**Identity provider logs for attributing Office agents sessions**

Entra sign-in events, gateway access logs, and your bootstrap endpoint's request log are the three kinds of record that can link an Office agents session to a specific user in a direct provider deployment (Amazon Bedrock, Google Vertex AI, or a gateway). Correlate the session, isolated by `session.id` in your custom OpenTelemetry collector, against these logs. The step supplies the identity that the spans lack, as they carry no `user.email` or `user.account_uuid` in this mode.